**Who notices the refusal? A conversation between two engineers about Claude API fallback**

Priya and Tomás were sketching a recipe assistant on a whiteboard when the subject of refused requests came up.

"If the Claude API refuses a request, we fall back, which means another model gets it," Priya said. "The open question is which part of the system makes that happen."

Tomás asked what the choices were.

"We plan to use Claude Fable 5, and for that model the fallback can take place on the server or in the SDK. Claude Platform also has a pattern where we write the logic ourselves. Our code detects the refusal, and our code sends the request to a second model."

"So in that last pattern nothing happens unless we check for the refusal," Tomás said.

"Right. Detecting it and resending the request are both our responsibility there."

He pointed at the box labeled "streaming" on the board. "People watch the recipe appear line by line. Does the server option force us to wait for a complete response?"

Priya shook her head. "Server-side fallback can be combined with streaming. We keep showing text as it arrives. If another model takes over partway through, the application can mark that spot in the response."

"Then the interface needs a way to show a handover in the middle of an answer," Tomás said, adding a thin line across the mock-up.

They ended with two reading assignments from Claude Platform's examples. Tomás took "Streaming a response with server-side fallback" to plan the interface, and Priya took "Retrying a refused request on another model" to estimate how much code the do-it-yourself route would need.